To edit, pause, resume or remove an endpoint that receives Claude API OpenTelemetry spans, an admin first opens that destination in the Claude Console. Edits are kept with **Save**, pausing and resuming use **Disable** and **Enable**, and removal is **Delete**, found under **More actions**. The way in is to click the destination while the **Workspace** filter shows **All** on the OpenTelemetry settings page, https://platform.claude.com/settings/opentelemetry.